**How to describe an icon in MCP 2026-07-28**

The Model Context Protocol (MCP) schema version 2026-07-28 uses the `Icon` type for an optionally-sized image that a user interface can display. Only `src` is required, while `mimeType`, `sizes` and `theme` are optional.

1. **Set `src` to a standard URI.** Use an HTTP or HTTPS URL, or embed the image as a `data:` URI with Base64-encoded image data. Hosting matters, because consumers SHOULD take steps to ensure that icon URLs come from the same domain as the client/server or from a trusted domain.
2. **Add `mimeType` when the image's own type is missing or generic.** It acts as an override, with values such as `"image/png"`, `"image/jpeg"` or `"image/svg+xml"`.
3. **List usable sizes in `sizes`.** Each entry should be a WxH string such as `"48x48"` or `"96x96"`, or `"any"` for a scalable format like SVG. Without the field, the client should assume that any size works.
4. **Set `theme` if the artwork suits one background.** `"light"` means designed for a light background and `"dark"` means designed for a dark one. Without the field, the client should assume that any theme works.

A PNG drawn for dark backgrounds:

```json
{
  "src": "https://example.com/icon-dark.png",
  "mimeType": "image/png",
  "sizes": ["48x48", "96x96"],
  "theme": "dark"
}
```

A scalable icon for either theme:

```json
{
  "src": "https://example.com/icon.svg",
  "mimeType": "image/svg+xml",
  "sizes": ["any"]
}
```

The second icon calls for extra care from whoever renders it. SVG files can contain executable JavaScript, so consumers SHOULD take appropriate precautions with them.